Dream creation in Claude Managed Agents is subject to default rate limits for as long as the feature is in research preview. A dream is an asynchronous job that reads a memory store alongside past session transcripts and outputs a reorganized memory store. Developers who need higher limits for creating dreams can ask for them by contacting support at https://support.claude.com.